**Q: My manager asked me to recommend how we should access Claude. I believed going straight to Anthropic was the only route. Are there others, and what should I compare?**

There are two routes: the first-party Claude API and cloud platforms, meaning AWS, Google Cloud or Microsoft Azure. Base the recommendation on four factors: your infrastructure, feature availability, compliance requirements and pricing preferences.

The first-party Claude API offers direct access to the latest models and features, with Anthropic billing and support. Cloud platform access is integrated with the provider's billing and IAM, and feature availability varies by platform. Authentication differs too, since on a cloud platform you use that platform's own credentials.